Claude in Chrome serves as the bridge to tools that have no connector, meaning no direct link that gives Claude access to the tool. As long as the tool lives in a browser, Claude can read its pages and act on them. A team dashboard or a vendor portal without a connector is therefore still within Claude's reach. If the tool requires authentication, the user signs in first, because Claude can't do that for them.